**I'm new to the Claude Messages API. How do I tell it which part of the world should run my request?**

You have two routes. The first is per request: add the `inference_geo` parameter to a `POST /v1/messages` call. It accepts `"us"`, which keeps inference on US-based infrastructure, or `"global"`, the default, which lets inference run in any available geography. In the JSON request body the field looks like this:

```json
"inference_geo": "us"
```

The second route is a workspace default, the `default_inference_geo` setting in the Claude Console, which spares you from repeating the value on each call. Use a supported model, meaning Claude 4.6 or later, because older models reject the parameter with a 400 error. Workspace inference geo settings can't be configured on Claude Models on Google Cloud (Anthropic managed).